Mariam's Python script asks a planning agent for a warehouse reorganization plan, pulls the text between two tags and saves it for her manager. Twice the saved file held nothing, even though the regex had matched.

Her agent runs on the Claude Agent SDK with `permission_mode="plan"`, the mode in which the agent writes a plan without executing actions. The Claude Cookbook chief of staff notebook, configured for `claude-opus-5-5`, handles her problem with a length check. Text inside `<plan>` tags counts only when it exceeds 200 characters after stripping, and anything shorter returns `None`:

```python
import re

def extract_plan_from_text(text):
    match = re.search(r'<plan>(.*?)</plan>', text, re.DOTALL)
    if match:
        extracted = match.group(1).strip()
        if len(extracted) > 200:
            return extracted
    return None
```

A match on empty or trivial content no longer counts as success. The caller can try another place where the plan may be, or raise an error, instead of writing a blank file.